Claude agents, as described in Anthropic's article "Building effective human-agent teams," share the day-to-day maintenance of a codebase: triaging feedback, planning, writing code, reviewing changes and reporting status. Each agent owns a clear task and works on its own schedule, while people set the goals and review output. The article adds that an engineering team at Anthropic started creating rosters to help codify human and agent roles, because doing so made driving their work much easier and more concrete.